Groups of 10 to 12 engineers, each working on a single product, get their own team space in the tool that Asana's engineering organization runs on. Asana uses it to manage its automated coding loop, where feedback from customers ends up as pull requests written by coding agents. Anthropic's article of September 29, 2026 identifies the tool, which is built for managing large engineering teams, as Command by Asana.